**Q: Saving a doc into a claude.ai Project from the TypeScript Agent SDK: can one call send inline text and a file together? And how is the final deliverable flagged?**

One call takes one source. The `Projects` tool's `project_write` method creates or replaces the doc at `path` from exactly one of two fields: `content`, which carries inline text, or `local_path`, which names a file inside the working directory. Setting `present_to_user: true` marks the written doc as the deliverable the user needs to see.

```json
{
  "method": "project_write",
  "path": "summary.md",
  "local_path": "out/summary.md",
  "present_to_user": true
}
```

The write goes to the Project attached to the session, and a doc already at that `path` gets replaced.